A reusable performance review in Claude Code can direct Claude to data access problems: N+1 queries and missing eager loading, unindexed frequently queried columns, inefficient joins or subqueries, missing pagination on large result sets, absent query result caching, and connection pooling issues. It can also cover algorithm efficiency: O(n²) or worse complexity when better exists, nested loops that could be optimized, redundant calculations, inefficient data structure choices, and missed memoization or dynamic programming opportunities. Both checklists appear in `performance-optimization.md`, the example command in Anthropic's November 25, 2025 CLAUDE.md guide, invoked as:

```
/performance-optimization
```